**For a response-rate endpoint in the clinical-trial-protocol skill, `--p1` is my treatment arm and `--p2` is control, right?**

It is the other way around. In the clinical-trial-protocol skill from Anthropic's anthropics/healthcare repository, `--p1` is the control group proportion and `--p2` is the treatment group proportion. A response rate or success rate is a binary endpoint, so the skill runs `scripts/sample_size_calculator.py` with `--type binary`:

```bash
python scripts/sample_size_calculator.py \
  --type binary \
  --p1 [control proportion] \
  --p2 [treatment proportion] \
  --alpha [user provided or 0.05] \
  --power [user provided or 0.80] \
  --dropout [user provided or 0.15] \
  --design [superiority or noninferiority] \
  --output waypoints/02_sample_size_calculation.json
```

Proportions run from 0 to 1. With 60% success expected in control and 75% in treatment, `--p1` would be 0.60 and `--p2` would be 0.75.